# How to prepare a runner pod template for the Agent Proxy egress rule

These steps are for Claude Code self-hosted runners on Kubernetes that use the self-hosted Agent Proxy (public beta) under the egress rule, a NetworkPolicy that restricts runner pods to the proxy.

**1. Add the label, DNS settings, hosts entry and sysctl.** Place `sysctls` in the pod-level `securityContext` that already holds the non-root settings.

```yaml
metadata:
  labels:
    egress: agent-proxy
spec:
  dnsPolicy: None
  dnsConfig:
    nameservers: ["127.0.0.1"]
  hostAliases:
    - ip: <proxy-ip>
      hostnames: ["<proxy-host>"]
  securityContext:
    sysctls:
      - name: net.ipv4.ping_group_range
        value: "1 0"
```

**2. Hold the runner until the policy is in force.** Some network plugins apply a policy a short time after the pod starts. This init container waits for three consecutive passes in which outside addresses are blocked and the proxy answers.

```yaml
spec:
  initContainers:
    - name: wait-for-egress-rule
      image: <your-registry>/claude-runner:latest
      command:
        - timeout
        - "60"
        - bash
        - -c
        - |
          connects() { timeout 2 bash -c 'exec 3<>"/dev/tcp/$0/$1"' "$1" "$2" 2>/dev/null; }
          passes=0
          until [ "$passes" -ge 3 ]; do
            if ! connects "${KUBERNETES_SERVICE_HOST:?}" "${KUBERNETES_SERVICE_PORT:?}" &&
              ! connects 1.1.1.1 443 && ! connects 169.254.169.254 80 &&
              connects <proxy-host> 8443
            then passes=$((passes + 1)); else passes=0; fi
            sleep 1
          done
      securityContext:
        allowPrivilegeEscalation: false
        capabilities:
          drop: ["ALL"]
```

After 60 seconds without success, the init container fails and the runner never starts.

**3. Confirm the outside address suits your network.** From a pod that the rule doesn't cover, try `1.1.1.1` on port 443. If the connection fails, substitute an address that the pod can reach on that port.

**4. Handle the metadata address with care.** Your cloud's metadata control may leave `169.254.169.254` answering. Before deleting its test from the script, verify that it returns no credentials or token and that the node's user data holds no secret.